A debugging session with Claude can run for many turns, and each Claude API request carries all of the earlier ones. The next request can reuse that whole history through prompt caching if the current request marks where the conversation ends. That end is the final content block of the newest turn, and the marker is set like this:

```json
messages[-1].content[-1].cache_control = {"type": "ephemeral"}
```

This `cache_control` breakpoint makes the conversation so far the prefix that the subsequent request reads.